**Where does my original database go when the restored one takes over?**

*We're restoring self-hosted Claude Managed Agents from a backup. It's loaded into `<database>_restored`. I assume the next step drops the live database and I repoint the server at the copy?*

Neither happens. Once the backup is loaded, you swap the two databases by renaming them. The copy named `<database>_restored` is renamed to `<database>`, the name your deployment already connects to, so your connection settings work unchanged. The database you were running isn't dropped: it's renamed to `<database>_upgraded` and remains on disk until you delete it, which is why a restore needs disk space for two databases. On Kubernetes, stop the dispatcher, sandbox pods, and servers before you rename anything.